Tax wording in a year-end appeal is referred to an accountant in Claude Academy's nonprofit marketing example. The timing is specific: the flag is raised before the appeal is sent, with a note that an accountant should confirm the language. It comes from Claude, working in Claude Cowork with an operations lead whose organization has no marketing staff.